Each round of a spreadsheet-cleanup agent adds a long chain of separate steps to the conversation in one turn. Its developer finds that the Claude API stores the full history again on every request, even though the payload bytes give no hint of a change.

The turn shape is the suspect. Prompt caching has a 20-block lookback window for finding the entry that an earlier request wrote. A single turn that appends more than 20 positions pushes the previous entry out of that window. Every request then rewrites the whole conversation to cache, even with byte-identical payloads, and `usage.cache_creation_input_tokens` stays near full conversation size.

Payload diffing and cache diagnostics show nothing here, so count the positions a turn adds, remembering that parallel tool-call runs collapse to one position. Automatic caching can miss the entry in this situation, which calls for explicit `cache_control` breakpoints.